The MCP Progressive Disclosure Working Group is a working group of the Model Context Protocol (MCP). It explores how MCP primitives, meaning Tools, Resources, Prompts and Tasks, might be organized beyond the flat lists that the protocol maintains. The group also studies how such organization might benefit both sides of a connection: the MCP servers and the MCP clients.